Tomasz administers Claude Enterprise for a managed security provider whose infrastructure is all on AWS. His manager has asked him to confirm by Friday that the incident response team will keep its verified cyber access once the company moves to Claude Desktop on Amazon Bedrock. He is inclined to say yes, since the team was approved already.

He has one check to make first. That access comes through the Cyber Verification Program (CVP), and on Amazon Bedrock the program's availability is limited. An existing approval doesn't settle the question, so Tomasz should read the Cyber Verification Program article in the Claude Help Center, which states who is eligible on Bedrock. With the eligibility answer in hand, he can tell his manager whether the plan can rely on CVP access there.